At a regional warehouse, an agent built on the Claude API moves stock between bins. One morning a response ends for an unfamiliar reason, yet it still contains a call that looks plausible. The developer wonders whether to execute it.

The tools use strict tool use (`strict: true` on the definition, which makes Claude's inputs follow the tool's JSON Schema). In rare cases, a strict call that doesn't match makes the response stop with `schema_enforcement_failed`. Such a response should be thrown away whole, and none of its calls should run, however reasonable they look.

The schema guarantee holds when the stop reason is `tool_use`. Under that stop reason, `input` follows `input_schema` and the tool name is valid. The warehouse code should read the stop reason before moving any stock and discard the response when it is `schema_enforcement_failed`.